**Why a diagnostic report shows a different key name**

A Claude Desktop diagnostic report can list a setting under a name that differs from the one an administrator wrote. For six renamed keys in third-party (3P) deployments, the report uses the earlier `cowork...` names, so a setting written as `allowedEgressHosts` shows up as `coworkEgressAllowedHosts`. Those older spellings remain valid, since they have no end date and newer releases read both forms. On any release older than 19.28495.0, the `cowork...` form is the one that must be used.